When the company about to report quarterly results is in healthcare, the operating items to track are scripts (prescriptions), patient volumes and pipeline updates. When it is in the financials sector, attention goes to net interest margin (NIM), credit quality, loan growth and fee income. Both sets come from the sector-specific operational metrics given to Claude by earnings-preview, a skill in the earnings-reviewer agent plugin of Anthropic's anthropics/financial-services repository on GitHub.